**Getting `host.name` and `host.id` from a Claude Desktop SSH session**

Receiving `host.name` and `host.id` in the OpenTelemetry export of a Claude Desktop SSH session takes a version check and one setting. First confirm that the session runs a copy of Claude Code at v2.1.326 or newer. Then edit the managed settings file the session reads on the remote machine, find the `env` block that enables telemetry, and add `OTEL_RESOURCE_INCLUDE_HOST` there with the value `1`:

```json
"OTEL_RESOURCE_INCLUDE_HOST": "1"
```